**Q: Our rule of thumb is that a schema failure means the request is malformed, so retrying is pointless. Does that hold when the Claude API stops with `schema_enforcement_failed`?**

It doesn't. This stop reason, which models later than Claude 5.5 can return when structured output fails to match your schema, comes from a valid request, and a second attempt can succeed. Discard the failed response, then resend the request from your own code. If you're on a message thread, send the retry in a new create request.

Account for server tools before you resend. They might already have run during the failed attempt, and they can run again during the retry, so the same tool work can happen twice.